`claude -p` runs Claude Code non-interactively, and the `/plugin` command doesn't run in that mode. Attempting it gets this reply from Claude:

```text
/plugin isn't available in this environment.
```

Plugins that you installed earlier do still load in a `claude -p` run. To install or manage plugins for such runs, use the `claude plugin` commands from your shell, for example `claude plugin install` or `claude plugin list`.